**The `slack_parent_channel` level under `sources`**

`slack_parent_channel` is a settings level in the `sources` block of `anthropic_beta_claude_tag_slack_channel`, the Anthropic Terraform provider's data source for a Slack channel set up for Claude Tag. The provider is in public beta. The `sources` block says which level each setting comes from. This level has one read-only string, `slack_channel_id`, and its value is the parent channel's identifier, starting with `slch_`. It is defined under `environment_id`, `guest_policy` and `instructions`:

```
sources.environment_id.slack_parent_channel.slack_channel_id
sources.guest_policy.slack_parent_channel.slack_channel_id
sources.instructions.slack_parent_channel.slack_channel_id
```